**Decision guide: matching a request to the Aiven plugin for Claude**

**Is the service one that the plugin deploys?** The Aiven plugin, found in the Claude plugin marketplace on claude.com, deploys managed services through Aiven. A request for Kafka, ClickHouse, OpenSearch or PostgreSQL falls within its named scope, and its listing extends that scope to other databases, streaming and apps.

**Do cost or setup time matter?** According to the plugin's marketplace listing, Aiven has a free tier available, and services are up and running in minutes.

**Is the user starting with nothing set up?** When someone asks for a database or data service, PostgreSQL for instance, the relevant skill is `aiven-getting-started`. Its stated aim is to "Get an agent from zero to a working Aiven service, with or without an Aiven account, without stopping to wait for a human." A missing Aiven account is thus a case that the skill is written to handle.

**Does the PostgreSQL database need to run in a particular cloud?** The plugin's `aiven-postgresql` skill deals with PostgreSQL on Aiven, which it describes as open-source and fully managed. That database can run in Oracle Cloud, UpCloud, OVHcloud, DigitalOcean, Azure, Google Cloud or AWS. A customer who wants it inside their own cloud account has the arrangement known as BYOC, which the same skill covers.